A lawyer at a logistics firm finds an answer she saved last year about an exemption threshold and considers pasting it into an email to a hiring manager. The answer came from the `wage-hour-qa` skill in the employment-legal plugin of Anthropic's claude-for-legal repository, and she should not assume it still holds. The skill does not track when an answer changes. If a threshold indexes, meaning it adjusts over time, or if the law shifts, the earlier answer goes stale. The skill's own jurisdiction note warns that many wage-hour rules index or change year over year. Its instruction for this case is short: "Re-ask for current." She can put the question to `/wage-hour-qa` again, naming the state, and the skill tells Claude to research the currently operative rule and note its effective date.